Thirty days is Anthropic's standard data retention for customers of the Claude API. It is also how long prompts and outputs are held for Anthropic's most capable models where safety monitoring requires retention; in that case the data sits in a governed store with automatic deletion, while the serving path keeps no state. API customers who want an alternative to the standard period can, provided the endpoint and the model are eligible, use Zero Data Retention.